Two checks are red on Kwame's pull request. One is a test of the function he just edited. The other is a job that died before it ran any test, the sort he usually retries by hand.

PR Steward, the agent that works on GitHub pull requests you open in repositories where it's on, treats these differently by default. For a failing check, it fixes and pushes when the failure is in code that the pull request touches, which covers Kwame's edited function. For a flaky check, it re-runs a failed job once, when the job failed before any test ran or passed earlier on the same commit, which covers the second job.

These defaults are instructions to Claude and describe what PR Steward aims to do. A `.claude/skills/steward/SKILL.md` file in the repository can change most defaults.